**Q: I'm writing an MCP client and assumed I have to register Events support once, up front, before anything works. Is that right?**

It isn't. The client's declaration is optional, and it travels in per-request capabilities. SEP-3415, the MCP Events extension proposal created 2026-10-05, says that a client MAY show it understands the extension by declaring `io.modelcontextprotocol/events` with an empty settings object in the request's `_meta`:

```jsonc
{
  // Other request fields...
  "params": {
    "_meta": {
      "io.modelcontextprotocol/clientCapabilities": {
        "extensions": {
          "io.modelcontextprotocol/events": {}
        }
      }
    }
  }
}
```

The binding rule concerns the other side's declaration: your client MUST NOT send `events/*` requests to a server that has not advertised the extension. Per-request client capabilities exist in protocol revision `2026-07-28` and later, which is the range that Events is defined for.